**Stage timers labeled "undefined"**

A game studio's agent localizes quest text in stages, and a build dashboard times each stage. The labels read "undefined," because the developer looks for a name on the stage events.

In Claude Managed Agents (beta), these stages are phases of a workflow run, the execution of a program that the agent wrote to run many agents. `workflow_run.phase_started` and `workflow_run.phase_ended` both include `workflow_run_phase_id`, and neither includes the phase's name. The names are in the `phases` list of the earlier `workflow_run.created` event, so store that list and find the entry whose `id` matches.

To stop the right timer, use `phase_started_id` on the end event. It holds the `id` of the start event being closed. Key each timer by the start event's `id`, and the pairing is exact.